**Is pausing a general feature in Claude Managed Agents? I saw `pause` somewhere and tried it on an agent.**

You saw it on deployments, the one resource that has it. Three lifecycle methods are specific to `client.beta.deployments` in the Python and TypeScript SDKs: `pause`, `unpause` and `run`. They sit next to `create`, `update` and `archive`, which makes six methods in total. Agents, environments, sessions and the other resources don't list `pause`, `unpause` or `run`.

The counterpart of `pause` is named `unpause`. To look at runs, use the separate deployment runs resource (`deployment_runs` in Python, `deploymentRuns` in TypeScript), which offers `list` and `retrieve`. Deployments are in beta, and their Go method names are not yet documented, so Go users should check the SDK repository.